**Q: When storing assistant turns, I group the thinking blocks at the top and drop the between-tool narration. Any issue on Claude Opus 5.6?**

Both steps cause trouble. With Claude Opus 5.6 on the Messages API, every thinking block must go back in its original position, so moving them to the top is out. Edited, reordered, or partly dropped thinking blocks return a 400 error.

The narration matters as well. On Claude Opus 5.6, text between tool calls that's longer than a sentence or two arrives as progress updates, which are `thinking` blocks. These must be returned along with the rest. So must empty blocks, and `thinking` blocks are empty by default. Store the assistant message exactly as you received it and echo it back that way.